A 90-second timeout applies to the final wait when you stop an old release of self-hosted Claude Managed Agents on Kubernetes. By this point, the dispatcher that manages sandboxes and the sandbox pods themselves are already gone, and only the servers remain. Reduce their Deployment to zero replicas, then wait for the pods to disappear:

```bash
kubectl -n cma-server scale deployment/$server --replicas=0
kubectl -n cma-server wait --for=delete pod -l anthropic.com/role=server --timeout=90s
```

The server Deployment's name comes from the shell variable `$server`.